Personalization, tone, visuals, emotion, values and clarity are six principles that one Claude marketplace listing describes as "research-backed" and as the basis of every email its plugin produces. The description is the listing's own claim. The plugin in question is Migma, which lets users run their email marketing from Claude.